**Typing the headers in a home-made client**

Mei is building an internal HTTP wrapper at an insurance software firm. One method fetches the record of a single Claude Managed Agents deployment execution, and she needs to decide which headers the method accepts and what type each one has.

That method calls the Claude API's beta Get Deployment Run endpoint, `GET /v1/deployment_runs/{deployment_run_id}`. The endpoint lists three headers, and all of them are marked optional:

- `anthropic-version` is a string.
- `anthropic-beta` is an array of AnthropicBeta values.
- `anthropic-workspace-id` is a string.

Mei therefore models two optional strings and one optional list. For sample values, she follows Anthropic's example requests, which all send `anthropic-version: 2026-10-21` and `anthropic-beta: managed-agents-2026-04-01`. Among those examples, the request for Claude Platform on AWS is the one that sends `anthropic-workspace-id`.